**Position in the key list and what it says about a transparency log key**

The key now signing checkpoints for a given algorithm is the first key listed for that algorithm when the Compliance API returns the verifier keys of an Access Transparency transparency log (beta). Any further keys of the same algorithm appear after it, newest first. Across algorithms, ECDSA keys precede all others. An empty list does not occur. The list is the `log_keys` field returned by `GET /v1/compliance/transparency_log/keys`.